### Our job queue already retries

**Question.** Failed jobs get requeued by our worker system, and I don't want the Anthropic Go SDK retrying underneath it too. Is there a global off switch?

**Answer.** Yes. Set the maximum number of retries to zero when you construct the client:

```go
import (
	"github.com/anthropics/anthropic-sdk-go/v2"
	"github.com/anthropics/anthropic-sdk-go/v2/option"
)

client := anthropic.NewClient(
	option.WithMaxRetries(0),
)
```

Passed to `anthropic.NewClient`, the option becomes the default for all requests made through that client. Each call makes one attempt and returns its error to your worker. Without the option the value is 2, meaning up to three attempts in total for errors the SDK treats as retryable, such as 429 or 5xx on `client.Messages.New()`.